Halfway through building a portfolio site, a student named Kofi finds that Claude Code has stopped answering, and he wonders whether his installation is broken. One of these lines is on screen:

```text
Your account is on hold and can't use Claude Code. View details or appeal: https://claude.ai/restricted
Your account is on hold and can't sign in to Claude Code. View details or appeal: https://claude.ai/restricted
```

Both mean that the Claude account behind his login has been suspended. The `can't use Claude Code` form appears when Claude Code tries to renew a saved login and learns of the hold. The `can't sign in to Claude Code` form appears when a sign-in completed in the browser reports it.

Kofi's next step is to open https://claude.ai/restricted, where he can view the details of the hold or appeal it.